**I saved the `ofid_` code from a failed connector sign-in. Can I hang on to it and file the bug whenever I get around to it?**

Waiting is a mistake, because the `ofid_` reference ID is time-limited. Its value is that Anthropic can use it to trace the exact claude.ai connection or sign-in failure on its own side, so report soon after the failure happens. If you've already let time pass, reproduce the failure, copy the `ofid_` value from the error URL, and file promptly on the `anthropics/claude-ai-mcp` GitHub issue tracker. Along with the ID, give your MCP server URL and what your server-side logs show during that attempt.